Pasting more than three lines, or more than 800 characters, into the prompt field of Claude Code agent view does not fill the screen. The text collapses so that the input stays a single line, and the new background session still receives all of it on dispatch. If you need to read or change the content before sending, a second paste of the identical text unfolds it in place. The collapsed form is the `[Pasted text #N]` placeholder. Agent view opens with `claude agents` and is a research preview.